The system prompt of a library's catalog chatbot still carries a line added long ago, when an earlier Claude model tended to skip lookups: "ALWAYS search the catalog, check every branch, and never stop early." Since the move to a Claude 4.6 model on the Claude API, a patron who asks "Can you say that more simply?" sets off a string of catalog searches.

That line is anti-laziness prompting, wording meant to push a model toward greater thoroughness or heavier tool use. Claude 4.6 models are more proactive than their predecessors and might overtrigger on instructions that previous models needed. The remedy during migration is to scale such guidance back. The developer softens the line:

```text
Search the catalog when the patron asks about a book or its availability.
```